Two partners at a translation bureau both went through the billing approval for a glossary-building app, a week apart. A confirmation email arrived after the first approval and none after the second, so they ask whether the second attempt failed.

With Linked billing, part of Claude Platform OAuth (beta), approval alone doesn't send the linking email. It depends on the code exchange, the step in which the app's back end exchanges the code after approval:

- The back end exchanges the code after the customer approves: an email is sent.
- The customer approves, but the back end never exchanges the code: no email.
- The customer approves again while still linked: no email.

The second partner's case is the third one. Emails about linking and unlinking link to the customer's Linked platforms page. Some organizations get no emails at all.